**Tracing which agent version an automated job uses**

Rafael edited his agent last week, and the scheduled job built on it seems unchanged. He wants to see exactly which agent, version, environment and vaults the job points to.

In the Claude API's Managed Agents beta, the job is a deployment, a configured instance of an agent, and `GET /v1/deployments/{deployment_id}` shows its references. This excerpt comes from Anthropic's example response:

```json
{
  "agent": {
    "id": "agent_011CZkYpogX7uDKUyvBTophP",
    "type": "agent",
    "version": 1
  },
  "environment_id": "env_011CZkZ9X2dpNyB7HsEFoRfW",
  "vault_ids": ["vlt_011CZkZDLs7fYzm1hXNPeRjv"]
}
```

The three references have different shapes. `agent` is an object holding an `id` starting `agent_`, `"type": "agent"` and a `version` number. `environment_id` is a single string starting `env_`. `vault_ids` is an array of IDs starting `vlt_`. Rafael reads `agent.version` to answer his first question.